**Handover memo: customer setup for Claude Managed Agents access**

To the engineer taking over agent access to our MCP server:

We accept workload authorization grants, a beta feature of Claude Managed Agents available by request. A grant is a short-lived JWT that Anthropic sends to our token endpoint to identify a customer's agent. What you record at setup determines what our verifier can check later.

**Collect the issuer, once per customer.** Ask for the customer issuer URL through a channel where you can confirm the customer's identity. Make sure it starts with `https://identity.anthropic.com/issuers/`, then store the full URL with that customer's account or accounts.

**Tell the customer what to send.** Give them the scopes to request. Our customers can have several accounts, so each account also gets an identifier, such as `acme-prod`, which the customer sets as `aud_tenant`.

**Offer a policy choice.** Customers need a way to decide what their agents may do. They can apply a single policy to all agents or restrict access by workspace or agent ID.

At verification time these records feed two of the required checks:

- Because we use `aud_tenant`, a grant without it is rejected. When it is present, the account it names must belong to the customer identified by the `iss` claim, and the token is issued for that account.
- The customer's policy is applied to the calling agent, using `workspace` or `agent_id` where access was narrowed. Checking the issuer and nothing else would let every agent in the customer's organization get access.

When you need to identify one agent, use `iss` and `sub` together. A `nickname` such as "Ticket triage" is never a basis for authorization.